Anyone looking for product docs or a privacy policy for this patent connector can find both addresses in its listing in the Claude marketplace. The privacy policy is given as https://www.deepip.ai/privacy-policy, and the product documentation as https://docs.deepip.ai/. Both pages belong to DeepIP, whose connector gives Claude search and retrieval over patent and IP-legal sources.